**Q: Total beginner here. The `mcp-server-dev` skills are installed in my coding agent. Is there some special command I have to memorize to kick off a new server?**

Nothing needs memorizing. Once the skills are installed, ask your agent to help you build an MCP (Model Context Protocol) server. The plugin's entry skill, `build-mcp-server`, triggers on natural-language requests, so a message such as "Help me build an MCP server" is a normal way to start. If you would rather be explicit, you can invoke `build-mcp-server` directly, using whatever skill-invocation syntax your agent has.